The Google Cloud BigQuery connector, as its Claude marketplace listing describes it, integrates analytical data into agent workflows. It does this by connecting agents with BigQuery, which lets actionable insights be provided directly to those agents. The listing gives the goal of the integration as "superior business results," and that wording is the listing's own claim.